**The forward proxy entry in `networkPolicy.egress.mcpServers`**

`networkPolicy.egress.mcpServers` is part of the egress policy in the Helm `values.yaml` of a Claude Enterprise MCP tunnel. On a running stack that is being moved to an HTTP forward proxy, it can hold an entry for that proxy, and the entry is temporary. When you finish the egress policy, which removes the pods' direct route to Anthropic, delete the forward proxy from `mcpServers` and nothing else. The remaining entries stay as they are.